**Onboarding notes for typed-SDK developers: before you write `auto` in Claude Managed Agents**

Welcome to the agents team. Your first change will probably switch a tool to the `auto` permission policy, which lets the server evaluate each call. The code is one line, and two consequences come with it.

**The line, by language.** PHP needs SDK 0.48.0 or later:

```php
permissionPolicy: BetaManagedAgentsAutoPolicy::with()
```

Java needs 2.63.0 or later:

```java
.permissionPolicy(BetaManagedAgentsAutoPolicy.builder().build())
```

C# needs 12.48.0 or later:

```csharp
PermissionPolicy = new BetaManagedAgentsAutoPolicy()
```

Go needs 1.72.0 or later, and the value goes in the `PermissionPolicy` union:

```go
OfAuto: &anthropic.BetaManagedAgentsAutoPolicyParam{}
```

If your project sits on an earlier release of any of these four, upgrade it, or construct the request with cURL or `ant`.

**First consequence: safe calls skip review.** Once the server determines that a call is safe, it executes just as under `always_allow`, before anyone has looked at it, and its effects may not be reversible. A custom tool is the exception in routing: your application runs it, so the call arrives at your client marked `allow`.

**Second consequence: what you send counts as intent.** The server reads `user.message` text and the description of a `user.define_outcome` event as coming from you. That text can turn a would-be denial into an allowed call, though some calls are high-risk no matter what it says. Untrusted end-user input that you forward in either place is read the same way. Before merging, list the tools that this end user should not run without review and set `always_ask` on each of them.